One sentence has lived in the prompt of a unit-conversion helper for home brewers since it ran on Claude Fable 5.1: "answer directly without deliberating." After the move to Claude Fable 5.2 at `medium` effort, the developer sees the model thinking anyway and suspects that the prompt failed to load.

The prompt is probably fine, because the two versions treat that line differently. Claude Fable 5.1 usually follows it. Claude Fable 5.2, in Anthropic's testing, kept thinking despite such a line at `medium` effort and above, and at `high` and above it thinks before almost every reply.

Thinking can't be switched off either: `thinking: {"type": "disabled"}` returns a 400 error on Claude Fable 5.2. The control for thinking depth is the effort parameter, so the developer should use a lower effort level for simple gallons-to-liters turns.